**HTTP status of Test a Telemetry Destination**

The Claude API's beta Test a Telemetry Destination endpoint, `POST /v1/organizations/telemetry_destinations/{destination_id}/test`, responds with HTTP 200 whether or not the destination answered the test span with a 2xx status. The outcome of the test is in the response body. A caller has to read `result.type`, which is either `success` or `failure`, because the status code does not separate the two cases.